Aisha is writing onboarding automation in Go for a fintech startup. One step registers a new callback address for the company's Anthropic organization. She declared one variable to hold the result of both the creation call and a later read, and the compiler rejected the assignment as a type mismatch.

The creation call is `client.Beta.Organization.Webhooks.New`, a beta method of the Anthropic Go SDK that creates an organization webhook endpoint via POST /v1/organizations/webhooks. It takes `anthropic.BetaOrganizationWebhookNewParams` and has its own return type, `*anthropic.BetaNewOrganizationWebhookEndpoint`. `Get` and `Update` on the same service return `*anthropic.BetaOrganizationWebhookEndpoint` instead, so Aisha needs two variables:

```go
// newParams is a filled-in anthropic.BetaOrganizationWebhookNewParams
created, err := client.Beta.Organization.Webhooks.New(ctx, newParams)

var query anthropic.BetaOrganizationWebhookGetParams
existing, err := client.Beta.Organization.Webhooks.Get(ctx, webhookEndpointID, query)
```

Here `created` holds the first type and `existing` holds the second.